Porting a queue monitor for self-hosted Claude Managed Agents (beta) from one SDK language to another means adjusting field names, because the casing of the queue stats fields differs by SDK. Java and PHP change the multiword names, while C# and Go capitalize all four:

| JSON field | Java, PHP | C#, Go |
| --- | --- | --- |
| `depth` | `depth` | `Depth` |
| `pending` | `pending` | `Pending` |
| `oldest_queued_at` | `oldestQueuedAt` | `OldestQueuedAt` |
| `workers_polling` | `workersPolling` | `WorkersPolling` |